Auto, the model router in unified Claude (beta for Enterprise plan organizations), can be rolled out gradually. To start with fewer members, turn it on for a custom role. If no custom role exists yet, create one and add members to it first. To test the router as an admin before members receive it, choose "Owners and Admins only," or choose "Default for specific roles" and select Owners, Admins, or both.